Before a new model capability or an experimental feature joins the standard Claude API, developers can still try it by including a specific header. Restricting the domains of `web_search` and `web_fetch` in Managed Agents is such a case, since its status there is Beta and it requires `managed-agents-2026-04-01`. Headers that provide this kind of early access are called beta headers.